**Q: Polling MCP events with an expired cursor. Which error code do I catch?**

None. Poll mode in the MCP Events extension (SEP-3415, created 2026-10-05) is the request/response mode that uses `events/poll`, and it never reports a gap as a JSON-RPC error. A gap means that the server started delivery later than the cursor (the opaque stream position) you supplied, so events were skipped. It shows up in the ordinary result body:

```
{events:[], cursor:<fresh>, truncated:true, hasMore, nextPollMs}
```

Check the `truncated` field on successful results. When it is `true`, your client SHOULD persist the fresh `cursor` and treat the response as a possible gap. Code that looks for gaps only in its error handler will miss them.